**Why would rebuilding a Claude request from a database row in Go take two calls? One decode seems like plenty.**

Each call in the Anthropic Go SDK has its own job. `UnmarshalJSON` populates the struct's fields so that your code can read them, but decoding alone can silently lose values. `param.SetJSON` (SDK v1.20.0 or later) attaches the raw JSON. For `MessageNewParams`, the SDK then sends that JSON in place of the body fields, even when you modify a field afterward. This applies equally to JSON from a database, from middleware or from an earlier request.

One case needs only `param.SetJSON`: a value that is itself a union, such as a single `MessageParam` or `ToolUnionParam`. Leave out `UnmarshalJSON` there, because once it fills a variant, the SDK sends that variant and not the raw JSON.